**Q: New to Claude Platform. I keep seeing values that start with `wrkspc_` in examples. How do I get mine, particularly for the default workspace?**

A: Those values are workspace IDs, such as `wrkspc_01AbCdEfGhJkLmNpQrStUvWx`, and they go in the `anthropic-workspace-id` header. To find one by hand, open the Workspaces page in the Claude Console at `platform.claude.com/settings/workspaces` and read the **ID** column. The default workspace has a row there along with the others.

For a script, call List Workspaces in the Admin API. That endpoint treats the default workspace differently: it appears in the results only when you pass `include_default=true`, so a call without that parameter won't give you the ID you're after.